**Could someone show me how to set up a cloud environment for Claude Managed Agents from Ruby? I'd like restricted networking but still want package managers and MCP servers allowed.**

Call `client.beta.environments.create` in the Anthropic Ruby SDK with a `name` and a `config` hash:

```ruby
environment = client.beta.environments.create(
  name: "my-dev-env",
  config: {
    type: "cloud",
    networking: {type: "limited", allow_package_managers: true, allow_mcp_servers: true}
  }
)
puts "Environment ID: #{environment.id}" # env_...
```

The outer `type: "cloud"` selects a cloud environment. Inside `networking`, `type: "limited"` is paired with two flags, `allow_package_managers` and `allow_mcp_servers`, both set to `true` here. The returned `environment.id` has the form `env_...`, and you pass it as `environment_id:` when starting a session. In-code creation like this suits programmatic provisioning; the recommended route otherwise is a version-controlled file synced with `ant apply`.